**Hooks and MCP servers for a main-thread agent**

An agent can list hooks and MCP servers in its frontmatter, and Claude Code applies both when that agent runs on the main thread. Support arrived in two steps, according to Anthropic's changelog. Hooks declared under `hooks:` began firing in 2.1.116, while servers declared under `mcpServers` began loading one release later, in 2.1.117. Both changes concern sessions started with the `--agent` flag.